Kofi has written two weather tools in TypeScript and wrapped their setup in a function, yet running his script does nothing: no process waits for a desktop app to talk to it. He needs the last few lines that put the server on the air.

For a Model Context Protocol (MCP) server that communicates over stdio (standard input and output), the TypeScript SDK provides `serveStdio`. It takes a factory function, here `buildServer`, which creates an `McpServer`, registers the tools and returns it. An options object follows with an `onerror` callback.

```typescript
serveStdio(buildServer, {
  onerror: (error) => {
    console.error("Weather MCP Server error:", error);
  },
});
console.error("Weather MCP Server running on stdio");
```

Kofi passes `buildServer` itself, without calling it. Both messages go through `console.error`, which keeps them off stdout; writing to stdout in a stdio server corrupts the JSON-RPC messages.